On Sunday evening a regional sales manager at a software reseller looks at the calendar and sees the team's pipeline review at nine the next morning. She has dozens of opportunities in Salesforce and wants to walk in knowing which ones are still live, which ones moved since the last meeting, and which one deserves the first ten minutes.

Sales Analytics Agent, a plugin listed on the Claude marketplace at claude.com/marketplace/plugins/sales-analytics-agent, is built for this preparation. According to its listing, it helps a user get ready for a Salesforce pipeline review by showing three things: what's open, what changed, and which deal to discuss first. Those three match her questions directly. To use it, she opens the plugin's page and selects "Add to Claude."